**I was told the TRES Finance Ledger Reconciliation export is just a summary sheet plus a single reconciliation sheet. Is that right?**

No, the workbook is larger. According to the report catalog in the tres-report-advisor skill of the TRES Finance plugin for Claude Code, the Ledger Reconciliation report (`RECONCILIATION_LEDGER`) has 7 Excel tabs:

1. Summary
2. Inventory Reconciliation
3. Running Token Reconciliation
4. Running Fiat Reconciliation
5. Historical Token Reconciliation
6. Historical Fiat Reconciliation
7. Roll Forward Reconciliation

The Running and Historical reconciliations each come as a pair, one tab for tokens and one for fiat. The catalog recommends beginning on Summary and moving to the other tabs only when checks fail.